**We're updating names and prices across a mix of Word, Excel, PowerPoint and PDF files. Isn't a bulk find-and-replace going to wreck the exceptions?**

A blind replace might, but Claude's file creation feature takes context into account when it edits. It can batch edit Word documents, PDFs, Excel sheets and PowerPoints in one pass while keeping their original formatting.

Its context-aware find-and-replace handles the kinds of exceptions you're worried about. For example, Claude can keep the formal "Acme Inc." in legal sections while using "Acme" elsewhere. It can change "Customer Success" to "Customer Experience" everywhere except in job titles. It can also convert Euro prices to USD with proper calculations while preserving historical data.